On the shop floor of an electronics assembler, production tracking runs on software that a staff programmer wrote years ago, and the new plant manager wants to know how to get data out of it. The Claude for Manufacturing plugin's known-systems reference covers this category, MES (manufacturing execution systems). It names Tulip, Plex MES, Aegis and Critical Manufacturing as what plants run, "plus a great deal of homegrown".

Cloud MES products have APIs, the reference says, while homegrown usually means a database or an export. Its registry of access tiers reflects the difference: Tulip, with an API available, is Tier 3, and homegrown MES is Tier 4 or 7. For a homegrown system, the customer's own developer is "the only reliable source of truth", so the manager's next step is a conversation with that programmer.